**A teammate insists Google hosts and runs the model service behind "Claude Models on Google Cloud (Anthropic managed)". The name confuses me. Which company does what?**

Your teammate has the roles mixed up. Anthropic operates this offering, and the service itself is the Claude API. Google Cloud's part is access and billing: you reach the API through your own Google Cloud project, and Google Cloud takes care of who gets in and how usage is billed.

Some of the confusion comes from there being two Google Cloud offerings for Claude. The Anthropic managed one is only one of them, so confirm which offering your team uses before following setup instructions written for it.